**Q: Go SDK, removing an org spend limit. Method and return type?**

Call the beta method `client.Beta.Organization.SpendLimits.Delete` in the Anthropic Go SDK. Its only arguments are a `context.Context` and the spend limit's ID as a string, with no params struct to build.

```go
resp, err := client.Beta.Organization.SpendLimits.Delete(ctx, spendLimitID)
```

On the wire this is DELETE /v1/organizations/spend_limits/{spend_limit_id}. The return values are `(*anthropic.BetaOrganizationSpendLimitDeleteResponse, error)`. That is a dedicated delete response type, so `resp` can't be stored in a variable typed `*anthropic.BetaSpendLimit`, which is what `SpendLimits.Get` and `SpendLimits.Set` return.